**`anthropic.com/session-id` label in a manual volume delete**

The `anthropic.com/session-id` label selects the Kubernetes object that owns a session's volume in self-hosted Claude Managed Agents. Deleting that object frees a deleted session's leftover volume and removes its files, unless the reclaim policy is `Retain`. Confirm the deletion first, with the port forwarded and `ANTHROPIC_API_KEY` set:

```bash
ant --base-url http://127.0.0.1:8400 beta:sessions retrieve --session-id <session-id>
```

Stop if a session is printed, because it isn't deleted. Continue only on `404 Not Found` with `Session not found`, and use `sandboxclaims` in place of `sandboxes` outside GKE:

```bash
kubectl -n cma delete sandboxes -l anthropic.com/session-id=<session-id>
```